A marketing agency keeps its brand style guide where a copywriting agent can consult it. The editors want to be sure that no session alters the shared guide that other sessions rely on.

In Claude Managed Agents (beta), they can keep the guide in a memory store, which Anthropic hosts, and attach it with `read_only` access. With a self-hosted sandbox, the worker process holds a local copy under `/mnt/memory/`, and three protections apply:

- The worker's `write` and `edit` tools refuse to write under the store's directory.
- Nothing from that directory is uploaded by the worker.
- The memory store endpoints reject requests that use the session's `secret` (`Secret` in C# and Go) to write to the store.

The setting has a limit: it protects the store from upload, not from local modification. A `bash` command, for instance, can still change the sandbox's copy.